Before an agency rolls a new tool out to its account team, Priya, who handles operations there, writes down exactly what it contains and which outside service it talks to. This time the tool is Google Merchant Center by Markifact, a plugin in the Claude marketplace.

Her inventory has one connector and seven skills. The connector is named Markifact and connects to api.markifact.com. The skills, each covering a kind of task, are:

- `getting-started`
- `google-merchant-center`
- `google-merchant-center-audit`
- `google-merchant-center-disapprovals`
- `google-merchant-center-products`
- `google-merchant-center-promotions-shipping`
- `google-merchant-center-reports`

Six of the seven names begin with `google-merchant-center`; the exception, `getting-started`, covers onboarding. Priya notes api.markifact.com as the address the plugin reaches.